Personal data in URLs, integrations, ecommerce, key events, events and traffic quality are among the subjects examined in a 58-check audit of a Google Analytics 4 (GA4) property that runs in Claude. The same audit also looks at data streams, attribution, retention and settings. These ten areas come from the Claude marketplace listing for the plugin called GA4 Audit by Markifact.